**Environments that Claude Desktop creates automatically**

Desktop-created environments are saved local and SSH environments that the Claude Desktop app adds on its own. A saved environment records where Claude Code runs and, for local and SSH, which folders it works in. The first time you open the Code tab in the current layout, Desktop creates up to eight of them, based on the local and SSH folders you used most in the last month. You can edit or delete any of them.